**Q: We own all our iPads and they're enrolled in Intune. Can I get Claude onto them automatically, or does each person have to go and fetch it?**

Either is possible. For company-owned devices enrolled in Microsoft Intune, add Claude for Intune (the managed Claude app for iOS and iPadOS on the Enterprise plan) as an iOS store app, then assign it to user groups or device groups. The assignment type decides how it arrives:

- **Required:** the app is pushed to the devices and installs automatically.
- **Available for enrolled devices:** employees install it from Company Portal.

In both cases, create the Intune app-protection policy before anyone signs in, because employees who sign in without one are signed out right away.